Three teams at a logistics firm each work in a different cloud: one on Amazon, one on Google and one on Microsoft. Mei Lin writes the shared GitHub workflow templates and needs to know how to tell the Claude assistant which cloud each repository should use.

Claude Code Action, which runs Claude Code on GitHub PRs and issues, selects the provider through an input on the `anthropics/claude-code-action@v1` step. The input is `use_bedrock: "true"` for Amazon Bedrock, `use_vertex: "true"` for Google Vertex AI, and `use_foundry: "true"` for Microsoft Foundry. The direct Anthropic API is the default method.

Her template for the Google team contains this step, using the documentation's example model name:

```yaml
- uses: anthropics/claude-code-action@v1
  with:
    use_vertex: "true"
    claude_args: |
      --model claude-4-0-sonnet@20250805
```

The other two templates use their own input and a model name specific to that provider. All three clouds authenticate through OIDC (OpenID Connect) exclusively.